Scoping, rotating and revoking are three things that can be done to a token without disturbing the rest of what an account is able to do. A password offers none of that separation, being a standing secret with neither an expiry nor a scope. That contrast is the reason the Claude for Manufacturing plugin's custom-connector skill, found in Anthropic's claude-plugins-official repository, permits only tokens and OAuth for connector credentials and forbids passwords.